**My script registers Slack channels for Claude Tag, and a teammate already set a few up by hand in claude.ai. I believe rerunning it is safe and just hands back the existing channels. True?**

True. The Set Up Slack Channel endpoint in the Claude beta API sets a channel up for Claude Tag and returns it with its identifier:

```
POST /v1/organizations/claude_tag/slack_channels
```

When the channel is already set up, you get the existing channel back, so the request can be repeated. That holds however the setup happened: in claude.ai, through Claude's first use in the channel, or by an earlier request to this endpoint.